**Swapping the toolbox when the user changes tabs**

In a photo editing app, the chat assistant gets cropping tools on one tab and color tools on another, all within one conversation. On Claude Sonnet 5.5 the developer saw no trouble. On Claude Sonnet 5.6, the first message after a tab change fails.

The failure is the "bound to a different conversation" 400 error. Whenever a Messages API request sends a thinking block back, the API checks that the system prompt, tools, and messages before that block are unchanged. Replacing the tool list fails the check, and Claude Sonnet 5.6 returns the error by default.

Since the same request might succeed on Claude Sonnet 5.5, a clean record there proves little. Before switching models, a developer should search the code for anything that alters the system prompt, the tools, or earlier messages mid-conversation.